Nadia leaves one Claude Code terminal open through her whole workday as a support engineer. Before lunch she used up her web lookups, and after lunch they worked again without her changing anything. She wants to know why, and whether the pace can be adjusted.

On Claude Code v2.1.290 or later, the WebSearch limit of an interactive terminal session refills over time, at about 100 calls per hour. The limit itself is 200 calls, so waiting is one way to get searches back. To change how quickly calls return, Nadia sets `CLAUDE_CODE_WEB_SEARCH_REFILLS_PER_HOUR` to a number of calls per hour:

```bash
export CLAUDE_CODE_WEB_SEARCH_REFILLS_PER_HOUR=50
```

That example sets the rate to 50 calls an hour. The size of the cap is controlled separately, by `CLAUDE_CODE_MAX_WEB_SEARCHES_PER_SESSION`.